Finding which repos still depend on a deprecated function such as `handleAuth` can be requested in an ordinary sentence from Claude Code, with no slash command. The same holds for finding recent commits that modified database migration files across all backend repos, and for tracing where a type such as `UserSession` is defined and listing every file that references it. These three plain-language requests are the examples in the Claude plugin marketplace listing for the Sourcegraph plugin, which also offers slash commands.